Every morning, the support agent at a bicycle-rental company forgets which docking stations jam in cold weather, so a developer named Priya pastes yesterday's notes into each new conversation by hand. She wonders whether a newer model would come with a finished, non-beta way to keep those notes.

Her agent runs on Claude Managed Agents, where each session starts with a fresh context by default and loses its accumulated state when it ends. Memory stores fill that gap: they give an agent persistent memory that survives across sessions. They are in beta on every model, so moving from `claude-haiku-4-5-20251001` to `claude-opus-5-5` leaves that status unchanged. Priya can choose a model on other grounds and treat memory as a beta feature either way. On the Claude API, her memory store requests carry the `agent-memory-2026-07-22` beta header.